**`Authentication failed`: an opaque message in Workload Identity Federation**

`Authentication failed` is the message on the `401` `authentication_error` response that Anthropic can return when a Workload Identity Federation exchange fails, that is, when a workload cannot trade its identity provider's JWT for a Claude API access token. The response is opaque and does not explain the refusal. The Claude Console records the deny reason on its authentication history page, `https://platform.claude.com/keys/workload-identity?tab=history`. When Okta is the provider, look first at the federation issuer's `issuer_url`, since a mismatch there is the most common Okta-side cause.